**I've been using Claude for Government heavily this week and I'm worried about running out. If I hit my limit, am I locked out for good? And can I see how close I am?**

Hitting a limit is temporary. When a limit fills in Claude for Government, your access pauses until that limit resets. You can track this on the **Usage** tab of the Account portal, your personal area of the web portal. The tab shows how much of your personal allowance you have used and when it next resets. Reach it by opening your agency's Claude for Government address followed by `/gateway` in a browser and signing in. Your organization's owner is the person to ask about the allowance itself.